Docker Compose deploys MCP tunnels for Claude Enterprise on a Linux host, and its setup procedure includes testing a tool call. During an upgrade, Docker Compose commands run in the install's deployment directory unless a step says otherwise. Docker doesn't check the signatures that Anthropic's release workflow puts on the `tunnel-gateway` and `tunnel-client` images, so those need checking before each install or upgrade.